`/miro-code-spec` is a custom skill in the Miro plugin for Claude Code, intended for development workflows. It extracts the content of a Miro board into local spec files. Those files are meant for planning and implementation. It is one of two development skills in the plugin, the other being `/miro-code-review`.